During a code review, Kwame notices that a teammate's helper function for looking up an organization invitation throws its own error whenever the caller supplies no API version string. He wonders whether that check is really necessary.

The helper calls the Claude API's Get Invite endpoint, `GET /v1/organizations/invites/{invite_id}`, which retrieves an invite by ID. On this endpoint the `anthropic-version` header is an optional string, so the helper does not have to treat a missing value as a caller's mistake. When the team does want to send the header, the example request for the endpoint shows the form, with the value `2026-10-21`:

```bash
curl https://api.anthropic.com/v1/organizations/invites/$INVITE_ID \
    -H 'anthropic-version: 2026-10-21' \
    -H "Authorization: Bearer $ANTHROPIC_API_KEY"
```

Kwame suggests making the argument optional and passing it as a string when present.